**A Claude Code subagent that gained file tools you didn't list**

If a custom subagent in Claude Code can read, write or edit files even though you never granted those tools, look for a `memory` field in its frontmatter. Enabled subagent memory brings Read, Write and Edit with it, and their reach extends beyond the memory directory. To take one away, name it under `disallowedTools`, as here for Write:

```yaml
memory: user
disallowedTools: Write
```